A bioactivity value is easier to assess when it can be traced to where it was first published. In ChEMBL, all bioactivity data has full provenance back to the original publications, plus confidence scores and data validity flags. The records are standardized and curated by hand from high-throughput screening campaigns, clinical trials databases, and medicinal chemistry literature. Claude receives them through the ChEMBL connector, whose provider side runs queries against ChEMBL's SQL database and RESTful API.